# Briefing: who can install the Linear × Claude Managed Agents bridge

**The exposure.** The bridge server in the Linear quickstart of `anthropics/claude-quickstarts` starts its OAuth install flow at `/oauth/authorize`, and no login stands in front of that endpoint. Anyone able to reach the server could install the agent into a Linear workspace they administer. From then on, each mention in that workspace would run a Claude Managed Agents session on the bridge owner's Anthropic credentials.

**The default.** The gate fails closed. When the environment variable `LINEAR_ALLOWED_ORG_IDS` is unset, the first workspace to install is the only one served. An install from a different workspace afterwards receives a 403, its token is revoked, and webhook events from it are ignored. The quickstart's setup guide therefore says to install your own workspace right after starting the server and to check that the log line names it.

**Making the choice explicit.** `LINEAR_ALLOWED_ORG_IDS` takes a comma-separated list of Linear organization IDs. Setting it pins the choice of workspace, or lets the bridge serve more than one. The server logs the organization ID on each install, which is where to find the value.

**Changing hands.** To give the bridge to a different workspace, delete `.linear-tokens.json` and install again.

**Callback protection.** Each run of the flow also uses a `state` value that works once and expires after 10 minutes, so a callback succeeds only if this server started it. Pending states do not survive a server restart. The message "Unknown or expired state" means the install has to begin again from `/oauth/authorize`.